**Amazon Bedrock Guardrails: blocking a response mid-stream**

An Amazon Bedrock Guardrail, the content filter that can be applied to Claude Code on Amazon Bedrock, may block a response after part of it has already streamed. In that case Claude Code keeps the text streamed so far. The reply then ends with the message that is configured on the guardrail for blocked responses.